A law librarian, Eamon, has a small budget and must tell his colleagues which research databases can be used with Anthropic's Claude for Legal plugins without buying anything.

Among the research connectors, which link Claude to legal databases, CourtListener is the public one, with an optional API key. It provides federal dockets and opinions and serves `legal-clinic`, `ip-legal`, `litigation-legal` and `law-student`.

Three others each need a customer subscription, meaning the customer's own account and API key. Trellis supplies state court dockets and motions to `litigation-legal`. Descrybe offers case law research and summarization to `legal-clinic`, `ip-legal` and `law-student`. Solve Intelligence covers patent drafting and prosecution for `corporate-legal` and `ip-legal`.

Eamon tells a litigator that federal dockets are reachable through CourtListener, while state court dockets through Trellis depend on a subscription.